**Q: Spread's signed off in Excel. Do I need to retype the whole deal history when I start the memo in Word?**

No. Your conversation in Claude for Excel carries over into Claude for Word. When you open the credit memo template in Claude for Word, Claude already knows which ratios moved and which exceptions you decided to surface for committee. A short instruction is enough:

```
draft the credit summary and the exceptions section
```

Both add-ins need to be installed. The carryover runs from Excel to Word. The earlier step, from your first conversation with Claude into Claude for Excel, needs a pasted brief, since Claude for Excel begins a conversation of its own.